**I saw "directional" next to the result in a colleague's eval tuning report for a Claude app. Mine doesn't say that. What triggers it?**

Your colleague ran without a split. In eval hill-climbing, where a Claude-powered app is changed and re-scored round after round, the final number follows how the cases were divided:

- **Train/test split (the normal case):** the result is the test-score delta between the baseline and the winning version.
- **No split:** the delta over the whole set is reported and labeled **directional**.
- **Optional three-way split:** the held-back test slice is run at the end, on the baseline and the winner only.

The label is a caution, since improvement on cases you read while iterating is part of the process and not the result.